**Q: How long should a meta description be, and what goes in it, according to Anthropic's small-business plugin?**

The content rewrite guide in the plugin's seo-ai-visibility skill says a meta description, the short summary written for a page alongside its title, should be under about 155 characters, read like a person wrote it, and contain a reason to click. Its example swaps generic claims for concrete services, a starting price and emergency availability:

```
Bad:   Okonkwo Mechanical provides HVAC solutions to residential and
       commercial customers with quality service and competitive pricing.
Good:  HVAC repair, installation, and maintenance across Bergen County.
       Tune-ups from USD 89. Emergency service 7 days. Family-owned since 2009.
```